**I turned on extended thinking for Claude on Amazon Bedrock and my code, which expects a single block of text, now gets something else. What changed in the response?**

With extended thinking enabled, Claude's response on Amazon Bedrock contains two parts instead of one:

- **Reasoning content part:** Claude's internal thinking process.
- **Text part:** the final response you actually asked for.

If your server sends "Write a short guide on recursion", Claude returns its reasoning and then the final text of the guide. Code written for a text-only reply needs to handle both parts, using the text part as the answer and the reasoning content part when you want to see how Claude worked through the request.